**Do I need to work out where a Claude Tag API 429 came from before retrying?**

No, the handling is identical. Read the `retry-after` header, wait that many seconds, and resend the request.

There are two possible origins, though, which helps explain a surprising `429`. Your organization may be over one of the Claude Tag API rate limits. Or, on a request that sets up a Slack channel, Slack may have limited the channel lookup that the setup performs. So a `429` on a setup request doesn't prove that you exceeded your own limits. The Claude Tag API is a beta available to Claude Enterprise organizations only.